**Q: Before I hook this up to Claude: what kind of data is in Open Targets? Is it only a gene-to-disease lookup table?**

It holds considerably more than that. The Open Targets Platform, which Claude reaches through the Open Targets connector, integrates publicly available datasets and uses them to build target-disease associations and to score them. Alongside those scored associations, it brings in annotation information on:

- targets
- diseases and phenotypes
- drugs
- variants
- GWAS (genome-wide association studies) and molecular QTL studies
- credible sets

The Platform also captures the most relevant relationships among these entities. That breadth supports systematic identification and prioritization of potential therapeutic drug targets.